`has_error=true` is a filter on ListDeploymentRuns in Claude Managed Agents (beta). Without it, the endpoint gives a paginated list of a deployment's runs, the records written for each scheduled or manual trigger attempt. With it, the list is narrowed to the runs that failed:

```
GET /v1/deployment_runs?deployment_id=...
GET /v1/deployment_runs?deployment_id=...&has_error=true
```